`claude-fable-5-2`, the model ID of Claude Fable 5.2, has a notable thinking pattern on the Claude API. At `high` effort and at the levels above it, this model thinks before almost every reply. Effort sets how many tokens Claude spends on the whole response, including how often it thinks. The qualifier "almost" matters, because an occasional reply can still come without thinking.